**Annotated snippet: the one Python call that removes a Claude Tag channel**

```python
client = anthropic.Anthropic()

deleted = client.beta.organization.claude_tag.slack_channels.delete(
    "slch_011CZkZmRt4vNq8sHbYw2KdX"
)
```

**The client.** This sample needs an Enterprise Admin API key in `ANTHROPIC_API_KEY`. The Claude Tag API is a beta that only Claude Enterprise organizations can use.

**The argument.** The string is the Slack channel's `slch_` ID in Claude Tag.

**What comes before the call.** The delete request is the last step of a sequence. Find the ID and set the channel's `enabled` setting to `false`. Check what the channel inherits from its Slack workspace. Review the channel in claude.ai and export the transcripts that you must keep. Only then send the request, because a removal can't be reversed.

**Why `enabled` goes first.** As a safeguard for channels in use, the API usually refuses to remove one where Claude is on. A restricted compliance configuration, such as zero data retention, is the exception: the setting can't be changed there, finding the ID is the whole first step, and the removal works with Claude still on.

**The response.**

```json
{
  "type": "slack_channel_deleted",
  "slack_channel_id": "slch_011CZkZmRt4vNq8sHbYw2KdX",
  "id": "slch_011CZkZmRt4vNq8sHbYw2KdX"
}
```

Both ID fields hold the same value. The channel's settings and Bundle attachments are gone at once, while its other data is deleted in the background.

**Status codes.** Once the removal has succeeded, requests that carry this ID return `404`. If the removal request returns `400`, check the channel removal rules. For any other failure, turn to Claude Tag API troubleshooting.